Two changes remain within reach of a role on Claude Platform on AWS whose `aws-external-anthropic:*` grant is tied to a single workspace ARN. First, given the ID of a telemetry destination, it can put its own workspace on that destination or take it off, although the account-scoped telemetry destination actions are not granted. Second, it can attach a previously registered encryption key to its own workspace without holding the encryption key actions. The IAM action that permits the key attachment is `UpdateWorkspace`.